Anthropic-managed execution is the implementation of programmatic tool calling (Claude calling tools from code that it writes) to use when you are on a supported platform and model, such as Claude Opus 5.6 on the Claude API, and don't need to run your own execution environment. The other two implementations are for cases where the managed offering doesn't fit. Self-managed sandboxed execution is the choice when security is critical. Client-side direct execution is the choice when your application can safely run arbitrary code and you want the smallest implementation.